An English department head plans a close-reading day, an essay-drafting day and a day that mixes both, and she wants to know how the handouts will differ. The `k12-lesson-differentiation` skill (GitHub repository anthropics/k12-teacher-skills) chooses the format of its ELA student materials by the lesson's strand.

| Strand | Format |
|---|---|
| Reading | A reading guide with text excerpts if needed, annotation prompts, comprehension tasks and a response prompt |
| Writing | A writing frame with a mentor text excerpt (if the lesson has one), a planning organizer and drafting space with scaffolds |
| Combined | Reading tasks followed by writing tasks, with scaffolds faded per rule R7 |

The R7 fade means that per-task support on the Below worksheet lightens on the second task and is gone from the third. Her three days would produce a reading guide, a writing frame and a combined sheet.